Tomás is building a language-practice app where learners chat with Claude for months. He is unsure how to hand over the earlier exchanges, and whether a devoted learner's history could ever be too many entries for one call.

In the beta Claude Messages API (`POST /v1/messages`), prior conversational turns go in the `messages` parameter. Every input message must be an object with both a `role` and `content`. The smallest form is one `user` message:

```json
[{"role": "user", "content": "Hello, Claude"}]
```

A request can also carry multiple `user` and `assistant` messages, which is how his app replays a lesson before the model generates the next message. A single request is limited to 100,000 messages, so his code should keep the array at or under that count for his longest-running learners.